# FAQ: commands and input in Claude Code agent view

Agent view is the research-preview screen, opened with `claude agents`, for dispatching Claude Code background sessions from an input at the bottom.

**Why was `/install-github-app` refused in a background session?**
Version 2.1.208 refused it, together with the `/mcp` settings list and its authentication actions, and showed a message naming the alternative. Version 2.1.213 allowed them again while a terminal is attached.

**Did `/model` have the same limit?**
Only in v2.1.208. In that one release the `/model` picker was refused in the same way, and typing `/model <name>` switched that session alone without also saving your default model.

**What happens to my text if I type a command agent view doesn't offer?**
It stays in the input, following a change in v2.1.203.

**What does `@` suggest in the dispatch input?**
Version 2.1.203 added the launch repository's registered git worktrees to the list, as long as they live inside the repository's directory tree.

**How do I see text that collapsed into `[Pasted text #N]`?**
Paste the same text a second time. Version 2.1.207 made the repeat paste expand the placeholder, not add another.

**Does a name that came from accepting a plan show up?**
Yes. Version 2.1.207 put that name on the background session's row.

**Can I open agent view with the `ultracode` effort value?**
On v2.1.210 or later, run:

```bash
claude agents --effort ultracode
```

Older releases dropped the value silently.